**Finding the right optional setting in the Claude apps gateway**

To load test the Claude apps gateway with no calls to a model provider, use `load_test_mode` in `gateway.yaml`. Showing developers a message at sign-in is the job of `login_notice`. Applying managed settings policies according to identity provider (IdP) group falls under `managed`, while OTLP forwarding to an observability stack falls under `telemetry`. An admin-curated list of models, with IDs per upstream, comes from `models` and `auto_include_builtin_models`. All are optional and have defaults.